**I already rely on the sandboxed Bash tool in Claude Code. Computer use runs inside the same sandbox, doesn't it?**

It doesn't. The sandboxed Bash tool isolates filesystem and network access for shell commands. Computer use, which lets Claude open apps, click, type, and see your screen on macOS, operates on your real desktop and has access to whichever apps you approve.

Claude does check each action, and it flags potential prompt injection coming from on-screen content. Even so, the trust boundary differs from the sandbox's, so don't assume the sandbox's isolation covers what Claude does in an approved app. Best practices are in the computer use safety guide at https://support.claude.com/en/articles/14128542.